**Doesn't Claude Code analytics only give org-wide totals? I want to know who might be struggling.**

It has user-level data too. Monitoring individual usage in Claude Code usage analytics is a way to spot team members who might benefit from additional support. The Usage tab shows every member's email address and total lines of code accepted for the current month, with search and CSV export.

One caution: someone absent from the reports may be running an old release. Version 2.0.28 is the first Claude Code version to support analytics, so have that person update to the latest version.

Access covers Team Owners and Primary Owners, Enterprise Owners, Primary Owners and Admins with the required seat, and Claude Console Admin, Billing and Developer roles.